A TRES Finance user may need to export a cost basis report, see results asset by asset, set fiat prices in bulk, or configure spec-ID rules for lot disposal. Other tasks include handling impairments and reevaluations, looking over financial issues, starting a recalculation, switching the costing strategy, or finding out whether a calculation has finished. All of these fall within the scope of tres-cost-basis, the cost basis skill in the TRES Finance plugin for Claude Code.